The live scores in Diego's football widget update correctly in Claude, yet the team crests never appear. Both come from outside servers, and he listed both servers in the same place.

His widget is an MCP App, an interactive interface inside Claude's conversation, and its allowlist in `_meta.ui.csp` is split by kind of request. `connectDomains` covers origins the app reaches with `fetch`, `XMLHttpRequest`, or a WebSocket. `resourceDomains` covers origins it loads scripts, styles, images, fonts, media, and web workers from. Crests are images, so their host belongs in the second list:

```json
{
  "_meta": {
    "ui": {
      "csp": {
        "connectDomains": ["https://api.example.com"],
        "resourceDomains": ["https://cdn.example.com"]
      }
    }
  }
}
```

Diego keeps the scores server in `connectDomains` and moves the image host to `resourceDomains`.